**Q: What format should I use to store grading results for an Agent Skill eval run?**

Each run gets a `grading.json` file with two parts. The `assertion_results` array has one entry per assertion (a verifiable statement about the output), and each entry holds `text`, `passed` (true or false) and `evidence`. The `summary` object holds `passed`, `failed`, `total` and `pass_rate`. This example shows one of four entries:

```json
{
  "assertion_results": [
    {
      "text": "Both axes are labeled",
      "passed": false,
      "evidence": "Y-axis is labeled 'Revenue ($)' but X-axis has no label"
    }
  ],
  "summary": {
    "passed": 3,
    "failed": 1,
    "total": 4,
    "pass_rate": 0.75
  }
}
```

Note that `passed` is a boolean inside an entry but a count inside `summary`. The `pass_rate` is written as a fraction, so three passes out of four is `0.75`.